**Q: Checklist for debugging a 400 from the Claude Enterprise member sign-out?**

`POST /v1/organizations/users/{user_id}/sign_out` (Admin API, beta) returns 400 for four causes:

1. The member is the primary owner: error code `cannot_sign_out_primary_owner`.
2. The endpoint isn't available to your organization: error code `organization_not_enrolled_in_beta`.
3. The request omits the beta value, and the message names it. The SDK and the CLI send it for you. Over HTTP, add:

```
anthropic-beta: admin-user-sign-out-2026-10-08
```

4. The `id` in the path doesn't start with `user_`. Pass an ID such as `user_01AbCdEfGhIjKlMnOpQrSt`, which `GET /v1/organizations/users` returns.

An ID that matches no member of your organization isn't on this list, because that case returns 404.